**Q: What are the rules for reading a Claude Fable 5.2 response? Our parser was written for Claude Opus 4.8 and grabs the first item in `content`.**

Stop relying on position. Claude Fable 5.2 responses can place `thinking` blocks ahead of `text` blocks, so `content[0].text` may not be the answer. Look at each block's `type` and select the `text` blocks.

If the parser also reads the `thinking` field, it should treat that field as display text only. For readable summaries of the reasoning, set `thinking.display` to `"summarized"`.

The change catches parsers whose Claude Opus 4.8 requests never asked for thinking. Thinking was off for those requests, whereas Claude Fable 5.2 runs a request with no `thinking` field using adaptive thinking.